A developer at a logistics company has finished writing the pieces of an add-on for Claude Code and wonders what separates a folder of files from something teammates can rely on. The `/plugin-dev:create-plugin` command answers this. It belongs to Anthropic's plugin-dev plugin, in the repository anthropics/claude-plugins-official, and it is a guided workflow for building Claude Code plugins.

Its last two phases cover the gap. Phase 7, Testing & Verification, tests that the plugin works correctly in Claude Code, and its output is a plugin tested and verified working. Phase 8, Documentation & Next Steps, ensures that the plugin is well documented and ready for distribution, and its output is a complete, documented plugin ready for use or publication. The developer tests first and documents afterward, in that order.